**Q: My bearer token works on Zoom Phone endpoints, but Zoom Contact Center endpoints give me a 401. The Contact Center scopes are in my app config, so scopes can't be the cause, right?**

Scopes can still be the cause. The Contact Center reference in the partner-built Zoom plugin for Claude, in Anthropic's knowledge-work-plugins repository, covers this case: one token calls Phone endpoints while Contact Center endpoints return 401 or invalid token. It advises confirming that the Contact Center scopes are on the active token, not only in the app config. It also advises a check on the person making the request: confirm that the requester has Contact Center admin permissions in the target account.